**What details should I have ready when I report a finding, and does gage calibration come into it?**

Step 1 of the ncr-writeup skill in Anthropic's Claude for Manufacturing plugin captures the finding for a nonconformance report (NCR) in structured form. It records the part and revision, the production work order, the lot, the operation where the problem was found, the quantity found, the measured or observed condition, who found it, and when, including the timezone. Calibration does come into it. The measurement is taken as recorded, with its gage. A characteristic measured on a gage whose calibration has lapsed is a finding of its own, so the skill checks the calibration date if one is available.